**Smallest possible diff for the `httpx` to `httpx2` move in `anthropic` 1.x?**

One line, if the module uses `httpx` only for the `anthropic` Python SDK. Alias the import of `httpx2`, the API-compatible fork, and leave the rest alone:

```python
import httpx2 as httpx  # was: import httpx
from anthropic import Anthropic, DefaultHttpxClient

client = Anthropic(
    timeout=httpx.Timeout(60.0, connect=5.0),
    http_client=DefaultHttpxClient(proxy="http://proxy.example", transport=httpx.HTTPTransport(retries=1)),
)
```

Handle a module differently when it also calls other services with `httpx`. Import both libraries there, switch only the SDK-bound objects to `httpx2`, and keep the other calls on `httpx`. Either way the module now imports `httpx2` directly, so add it to your declared dependencies.